Securing a Zoom OAuth app means covering public clients, CSRF (cross-site request forgery) and stored tokens. Each concern has a matching measure: public client security comes from PKCE, or Proof Key for Code Exchange; CSRF protection comes from the state parameter; and stored tokens call for encryption at rest. That three-item list appears under "I need to secure my OAuth implementation" in the zoom-oauth skill of the partner-built Zoom plugin for Claude, in anthropics/knowledge-work-plugins.